**Five changes switched on, and one may be doing nothing**

Imagine a faster Claude API setup that emerged from an eval-based search with five latency changes enabled together. Running it again with a single change disabled answers two questions at once. The shift in seconds, quality and cost per task tells what that change was worth, a figure called its share. No measurable shift in what the change was aimed at means it leaves the setup, which then ships with four changes, as fewer is preferred. Repeating this for every kept change is the removal check of a measured latency search.